**The `image` content block in a Message Batches request**

An `image` content block adds a picture to a request in the Message Batches API. It belongs in the `content` list of the user message inside the request's `params`. Its `source` object sets `type` to `"base64"`, gives a `media_type` such as `"image/jpeg"`, and carries the base64 string in `data`. A `text` block holding the question follows it. This Python request object, where `base64_string` is the encoded image, can go in the list passed to the beta-namespace method `client.beta.messages.batches.create`.

```python
request = {
    "custom_id": "image-analysis",
    "params": {
        "model": "claude-sonnet-5-5",
        "max_tokens": 1024,
        "messages": [
            {
                "role": "user",
                "content": [
                    {
                        "type": "image",
                        "source": {
                            "type": "base64",
                            "media_type": "image/jpeg",
                            "data": base64_string,
                        },
                    },
                    {"type": "text", "text": "Describe this mountain landscape."},
                ],
            }
        ],
    },
}
```